Priya, a bioinformatician, has a saved Claude skill that produces her news report whenever she asks for it. She wants it to run without her, yet she isn't sure what is missing. The target is an agent, an AI that works toward a goal on its own. Before building one, the Claude Academy course AI Fluency for Scientists (beta) has learners ask Claude for a comparison, in the chat where the skill was made:

```
I want to turn this skill into an agent. First I want to understand the difference. Make me a visualization that compares the anatomy of this skill with the anatomy of an agent that has the same objective, so I can see what additional pieces would turn this into an agent.
```

Priya then looks for the pieces that the agent has and her skill lacks.